**Mid-conversation system messages and the two ways to enable caching**

Mid-conversation system messages are `{"role": "system"}` entries placed inside `messages` in the Claude Messages API, built to be used alongside prompt caching. They create no cache entry themselves. A request is cached only when it includes `cache_control`, supplied either as the top-level automatic caching field or as an explicit breakpoint on a content block. If neither is present, nothing was cached, and the system message has no savings to keep. An explicit breakpoint looks like this:

```json
{
  "type": "tool_result",
  "tool_use_id": "toolu_03",
  "content": "...",
  "cache_control": { "type": "ephemeral" }
}
```